**`timedOut` on `GrepOutput` (TypeScript Agent SDK)**

`timedOut` is an optional boolean in `GrepOutput`, the type that the `Grep` tool returns in the TypeScript Agent SDK (`@anthropic-ai/claude-agent-sdk`). A value of `true` means the search stopped early, so the results may be incomplete. The field requires Claude Code v2.1.317 or later.

```typescript
timedOut?: boolean;
```